**Everyone else: the catch-all configuration**

**Everyone else** is the entry on the Claude Code Managed settings page of claude.ai that holds the catch-all, the configuration for members who match no group configuration. Click **Set** on it and add JSON. Pasting in the organization-wide configuration leaves those members with their current settings. If the catch-all is skipped, their local sessions get no server-managed settings in group-based mode, although endpoint-managed settings deployed on the device continue to apply. This is part of group configurations, available on Enterprise plans and not yet with HIPAA enabled.